Kwame, a contractor building tools for an accounting firm, was handed a workspace ID along with AWS credentials and asked to pull up the firm's agent runs. The address he was given ends in `/v1/sessions` and has no slot for a workspace, so he is considering pasting the ID somewhere into the path.

On Claude Platform on AWS the path stays as it is. The curl example for List Sessions, the beta Claude API endpoint that returns Managed Agents sessions, identifies the workspace with a request header:

```bash
-H "anthropic-workspace-id: $ANTHROPIC_AWS_WORKSPACE_ID"
```

Kwame stores the ID in the environment variable `ANTHROPIC_AWS_WORKSPACE_ID` and adds that line to a `GET` request to `https://aws-external-anthropic.$AWS_REGION.api.aws/v1/sessions`. The header says which workspace is meant, while authentication comes from AWS SigV4 signing, set in curl with `--aws-sigv4` and `--user`.